A tool that summarizes whole novels for book clubs has carried an old long-context header in its configuration for months. The developer is now adding a retry to a second model for refused requests and wonders whether to copy that header across.

The header is `context-1m-2025-08-07`. On models whose context window is 1M tokens, this beta has no effect. The retry she is building uses fallback credit (beta, `fallback-credit-2026-07-01`) on the Claude API: a refusal returns a token, and redeeming it avoids paying to cache the conversation twice. Redemption requires the same betas on both requests, and `context-1m-2025-08-07` is not among the exempt ones, so removing it from the retry alone would create a mismatch. For models with a 1M-token window, she should omit it from the request that might be refused and from the retry as well.